# Comparing asks under Claude Code's sec-default mod

An ask is a `tool.check` verdict that requests approval for a tool call. The sec-default mod decides whether a plugin a person installed may put its own ask over the existing verdict.

| Existing verdict | The person's plugin's ask |
| --- | --- |
| An allow | Stands, as stricter |
| An ask naming nothing (the mode's own, or an engine check no setting turns on) | Stands, as stricter |
| An ask naming a settings rule (`rule`), classic hook (`hook`), setting (`setting`), organization's ask cap on the tool (`ceiling`) or plugin | Held, with a notice to the person |
| An ask a host answers (`e.approver` is `host`) | Held, with the notice |

As for any hook's ask, a rule for the whole tool is not kept. A narrower rule the person saves is theirs but settles nothing while the hook asks.

An ask from a hook carries `plugin`, written by the engine and never by the hook, and a classifier's allow does not settle it. In sec-default's run past the user tier, a named plugin must be a built-in or an organization's, so a person's plugin cannot allow or reword that ask.

One named setting is the read block, `permissions.blockReadsOutsideWorkingDirectories`. It asks about a shell command reading outside the working directories and, while on, about a command the model wants run outside the sandbox. File tools refuse such reads outright, and that deny holds.

The answerer makes no difference to a held ask, whether it is a terminal dialog, the IDE pane, the desktop app's card, a host or nobody. The ask proceeds as with no plugin loaded, to auto mode's classifier and then to the answerer. With nobody, a plain `-p` run, `dontAsk` and a loop that cannot show a prompt refuse it; a teammate under a headless leader waits on its leader.